Code review passed twice, yet a bike-share operations bot still misses the Claude API prompt cache. Its system prompt embeds a table of docking stations, and nothing in the source looks variable.

Prompt caching matches the exact bytes of the rendered prompt, so some invalidators show up only in what gets sent. Three kinds tend to slip past reviewers: nondeterministic serialization, a library that reorders keys or fields, and a value that is constant within one request but changes between requests. The station table could list the same data in a different key order each time, or carry a value computed afresh for each call.

Comparing real traffic exposes all three. Log the full JSON body of several consecutive requests, strip the `cache_control` markers, and diff adjacent pairs. The first divergence inside the overlapping region is where the cache is invalidated.